Thirty to forty well-researched buyers, rather than 200 names, is the size of list preferred when building a universe of potential acquirers for a sale. Two further habits go with that preference: the seller is always asked if any buyers should be included or excluded, and buyers are shifted between tiers as feedback arrives during the process. This guidance for Claude comes from the important notes of the buyer-list skill, part of Anthropic's Investment Banking plugin in the anthropics/financial-services repository.